ProfAI, the AI coach from Section, was first prototyped with GPT-4. Section ultimately chose Claude, judging its performance superior as a strategic thought partner, according to Anthropic's case study, which does not name the Claude version. COO Taylor Malmsheimer explained the choice: "We've found that Claude's feedback and tone better aligns with what we need to create an engaging user experience."